A philosophy reading-group bot shows long supporting excerpts under each answer. Estimating the bill, its developer counts every excerpt twice: once as generated output, and again each time the conversation history is resent. The total looks alarming, and the plan is to drop the excerpts.

With citations in the Claude API, neither charge applies to the `cited_text` field, which holds the quoted passage. Internally, the model writes citations in a standardized format, and these are then parsed into cited text and document location indices. `cited_text` is handed over as a convenience, so it isn't counted toward output tokens.

The field is also excluded from input tokens when it is passed back in later conversation turns. The developer can display the excerpts and resend earlier answers with their citations intact, leaving `cited_text` out of both lines of the estimate.